**Q: Which Google logs help when Claude Tag says `injection failed` for our Google Cloud identity?**

Go to Cloud Audit Logs and find the Security Token Service API entry for the token exchange. If you named a service account for the identity in Claude Tag's federated agent access, also read the IAM Service Account Credentials API entry. If you use VPC Service Controls, check the Policy Denied audit log too. Allow for log delivery delay before concluding there was no attempt. An empty result isn't proof either way, because no entry can also mean that Google refused the exchange without logging it.